`allowlist.yaml` in the `legal-builder-hub` plugin follows the schema in `skill-installer/references/allowlist.md` and has five fields:

```yaml
mode:
registries:
publishers:
connectors:
licenses:
```

The `registries:` field holds what the user provided plus the default. Under `publishers:` go the GitHub owners or orgs that the user named or that own the trusted registries. The plugin's `cold-start-interview` skill writes the file and also summarizes the policy in the profile's `## Sources I trust` section so that a human can see it.